**The `limit` variable in a Python async tool loop**

`limit` is the number of seconds for which Anthropic's Python example for Claude async tools may hold a `wait` call, that is, leave it unanswered. It begins at 0. If every call in the Messages API response is named `wait`, it jumps to `MAX_WAIT_SECONDS`, which is 600 and is also the wait tool's `max_wait_seconds`. Each wait call with an integer `timeout_seconds` input can then lower it, never raise it.

```python
limit = 0
if all(call.name == "wait" for call in calls):
    limit = MAX_WAIT_SECONDS
    for call in calls:
        timeout = call.input.get("timeout_seconds")
        if isinstance(timeout, int):
            limit = min(limit, timeout)
```